Claude Meetings, Anthropic's beta that puts Claude on video calls, adds a separate page in claude.ai for each meeting. The page holds the notes, the transcript and anything Claude built. People from the organization who are on the invite can see it and edit what Claude made, and it can be shared from the page with others in the organization.